**Tokens and compute minutes: what running Claude in a GitLab pipeline uses up**

Tokens are consumed each time Claude interacts in a GitLab job, in amounts based on the size of the prompt and the response; how complex the task is and how big the codebase is both affect the total. Compute minutes are consumed too, because the work happens on your own GitLab runners under your GitLab plan's runner billing. These are the API costs and the GitLab Runner time of Claude Code GitLab CI/CD, a beta integration.